A professor who has no clinic handbook or intake form to upload can still come away from setup with both in draft form. Using answers already given about jurisdiction, practice areas and supervision style, Claude offers to write starter versions that the professor may edit and pass to the next semester's students. The offer is conditional on those uploads being missing, and it comes once the practice-area templates questions are finished. This instruction is part of the `cold-start-interview` skill in the legal-clinic plugin of anthropics/claude-for-legal.